Two traits set live-preview traffic apart from persisted events on a Claude Managed Agents (beta) stream. One is missing metadata: there is no `processed_at` and no `id` belonging to the event itself, only the identifier of the event under preview. The other is the type string, which breaks the `{domain}.{action}` pattern seen in names such as `session.status_running`. The events that show both traits are `event_start` and `event_delta`.